To avoid showing mobile users buttons that cannot work, a Zoom Meeting SDK Web app can test `navigator.userAgent` for iPhone, iPad, iPod or Android and hide the affected controls. The Zoom plugin's common-issues guide in anthropics/knowledge-work-plugins suggests this check because remote control, whiteboard editing, virtual backgrounds and the sending side of screen share are all unavailable in mobile browsers.

```javascript
const isMobile = /iPhone|iPad|iPod|Android/i.test(navigator.userAgent);
```